# Pull request description: move the refactoring agent from Claude Sonnet 4.6 to Claude Sonnet 5.5

**Motivation.** Anthropic measured two Sonnet upgrades on its SWE-bench Pro subset at default effort. Claude Sonnet 4.6 to Claude Sonnet 5 gained 5 points at 16% less per solved task. Claude Sonnet 5 to Claude Sonnet 5.5 gained about 10 points at 87% less per solved task, or 85% less at Sonnet 5's prices. For most work, the stated saving on that second step is up to 30%, so expect less than the benchmark figure.

**Required before merge**
- [ ] Check whether Sonnet 5.5 has data retention requirements.
- [ ] Follow its migration guide, since editing only the model ID can cause errors.
- [ ] Audit our prompts against the new model.
- [ ] Sweep effort, the parameter that controls thinking, tool calling, and self-verification. Default levels and the amount of thinking per level can differ between models.
- [ ] Compare score and cost per completed task against Sonnet 4.6.

**Reading the dashboards.** Identical text takes about 30% more tokens on Claude 4.7 and later models, so a per-token comparison makes the newer model look more expensive by construction. Judge this change on cost per solved task.

**Effort setting.** The agent starts at `high`, the Sonnet 5.5 default. At `medium`, Sonnet 5.5 scored about 7 points lower on the SWE-bench Pro subset for about 59% of the cost per task, and 62.7% against 77.8% on Anthropic's internal agentic-coding benchmark. On long-horizon coding, re-running failed tasks at higher effort turns that tradeoff back into a saving, which a follow-up can explore.

**Out of scope.** This change avoids `xhigh` and `max`, where Sonnet 5.5 can launch extra review rounds on finished work, adding time and tokens. Anyone enabling them should add the "Thoroughness at `xhigh` and `max` effort" prompt from Prompting Claude Sonnet 5.5 to the system prompt.